**Setting Claude Fable 5.2 aside, does paying five times more buy a clearly separate tier of bug-finding?**

The run-to-run ranges don't separate. On Anthropic's internal defect-search benchmark (ten runs per configuration on Claude Managed Agents, 130 planted defects), take the configurations without Claude Fable 5.2 that scored above mean F1 0.80, where F1 balances precision and recall. Every pair of their score ranges overlaps. Their mean cost per run stretched from $139 USD for a Claude Opus 5.5 orchestrator with Claude Sonnet 5.5 subagents (0.831, range 0.814 to 0.850) to $716 USD for Claude Fable 5.1 alone at `high` effort (0.847, range 0.829 to 0.861). Some means still differed measurably: Claude Opus 5.5 alone scored 2.3 points higher at `high` than at `medium` (95% interval 0.7 to 3.9).